Three of the partners that publish drivers for Claude's beta browser and computer toolsets (Anthropic Python and TypeScript SDKs) have code you can open on GitHub. Browserbase's toolset is a repository, while the Browser Use quickstart and the E2B example are folders inside a repository:

- Browser Use quickstart: `browser-use/browser-use`, under `examples/integrations/toolsets-for-claude`
- Browserbase toolset: `browserbase/claude-cua-toolset`
- E2B example: `e2b-dev/e2b-cookbook`, under `examples/anthropic-computer-use-orangehrm-js`